**The developer portal for Anthropic's directory**

The developer portal at claude.ai/directory/manage is where developers submit and maintain listings in Anthropic's directory of Claude plugins and connectors. A new submission takes three steps:

1. Select **Submit new**.
2. Under **What would you like to submit?**, choose **Plugin bundle** or **MCP connector**.
3. Work through the pre-submission checklist and the submit page for that kind.

Submitting requires a paid Claude plan.